Should anyone look at a session where an agent reached for something risky and was stopped? On a self-hosted Claude Managed Agents server, yes: such sessions deserve review too, alongside those rated high risk. Risk detection, which checks agent sessions for risky behavior, has a separate level for a try that got blocked, and that level is medium risk.